Autoscaling on CPU can miss an overloaded Claude apps gateway. Once a replica has as many upstream requests running as its limit allows (256 unless changed), further requests queue inside it and no scale-out follows. The remedy is a lower CPU target, one that sits under the CPU level replicas reach when they are over the limit. To find that level, look at replica CPU at the moments when the log shows the warning containing `client requests are open`.